An open-source Ruby library for meeting minutes ships type information for both Sorbet and RBS users. Its signatures describe a chat turn as `Anthropic::MessageParam`, and both sets break on Ruby SDK v2 (API version `2026-10-21`), where that name is a union of three role classes.

In Sorbet, the plain `Anthropic::MessageParam` type no longer accepts an instance. The type for the three classes is `Anthropic::MessageParam::Variants`. `MessageParam::OrHash` is gone, and each role class has an `OrHash` of its own.

In RBS, a value typed `Anthropic::MessageParam` exposes neither `role` nor `content`. The alias to use is `Anthropic::Models::message_param`, which formerly meant the hash form of a message and now means the union of the three classes.

For beta messages, the library writes `BetaMessageParam::Variants` in Sorbet and `Anthropic::Models::Beta::beta_message_param` in RBS.